Current balances in TRES Finance have a source of truth, according to the report catalog of the tres-report-advisor skill: a report that lines up with the Assets UI. Besides its raw_data tab, it offers five pivot tabs, named By Asset, By Wallet, By Platform, By Position and Cost Basis, for six tabs in total. This report is Asset Balances, and its API type is `RAW_BALANCES`.